When a project has no special needs around how Claude's tool calls get executed, writing code to collect multiple calls and format their results is avoidable work. The Claude API SDK offers a component for this, the Tool Runner, and most applications should use it. A team that wants to group calls into its own batches, decide their sequence, or treat failures in its own way should instead handle the parallel calls manually, since the manual pattern gives direct control over execution.